Five IAM actions in the `aws-external-anthropic` namespace control the agent routes on Claude Platform on AWS:

| Action | Routes |
| --- | --- |
| `CreateAgent` | `POST /v1/agents` |
| `GetAgent` | `GET /v1/agents/{id}` and `GET /v1/agents/{id}/versions` |
| `ListAgents` | `GET /v1/agents` |
| `UpdateAgent` | `POST /v1/agents/{id}` |
| `ArchiveAgent` | `POST /v1/agents/{id}/archive` |

`GetAgent` is the one that spans two routes, covering a single agent and that agent's versions.